**What goes into the Python call that defines a Claude Managed Agents cloud environment, and does the name matter?**

The call is `client.beta.environments.create`, and it takes a `name` and a `config`. Choose a unique, descriptive name, since that is how you tell environments apart. Inside `config`, `"type": "cloud"` selects a cloud sandbox, `packages` lists dependencies to install, and `networking` controls outbound access.

```python
environment = client.beta.environments.create(
    name="report-builder",
    config={
        "type": "cloud",
        "packages": {"pip": ["pandas"]},
        "networking": {"type": "limited", "allow_package_managers": True},
    },
)

print(f"Environment ID: {environment.id}")
```

Keep the returned ID, because sessions reference it when they start. Claude Managed Agents is in beta. If you want sandboxes to run on your own infrastructure, self-hosted sandboxes are the alternative to `type: cloud`.